An account executive at a logistics company has a call in twenty minutes with a buyer he last spoke to months ago. He can't remember where the deal stood, and he knows that afterward he'll need to send a message that doesn't read like a template.

His team keeps its records in HubSpot, so the HubSpot Sales plugin for Claude fits both needs. Its call prep skill lets him prepare for any call with full CRM context, meaning the information held in the customer relationship management system, here HubSpot. Its follow-up drafting skill writes personalised follow-ups grounded in deal history.

Before dialing, he uses call prep to catch up on the account. Once the conversation ends, he has Claude draft the follow-up, which draws on the history of that particular deal for its content.